A parent whose teenager shrugs at every homework question wonders how an educator who champions AI thinks about curiosity at home. Jeff Rubin, who led Syracuse University's rollout of Claude, touched on this in Anthropic's customer Q&A. Growing up in the late 1970s and '80s, he had an encyclopedia, which was the boundary of what you could know "about an aardvark or anything else." Then came Google, Wikipedia and now AI. Rubin said that in his household, where his sons were 20 and 18, he no longer allows the words "I don't know." His reasoning was that there is no reason not to know, because today's generation has access to much more than any previous one, which he called "an incredible thing."